**Decision guide: does SmartBear MCP cover the tool a team uses?**

A team that works with SmartBear products and wants AI access to them can check its tools against SmartBear MCP, a plugin in the Claude marketplace. The plugin supplies an MCP (Model Context Protocol) server, and its listing says that the server is for AI access to SmartBear tools.

*The team uses Zephyr, QMetry or QTM4J.* Each of these three is named in the SmartBear MCP listing as a tool that the server includes.

*The team uses Swagger or PactFlow.* Both are named as well.

*The team uses BugSnag or Reflect.* These two complete the set of seven tools that the listing names.

*The team uses several of them together.* A group that relies on, say, BugSnag, PactFlow and Zephyr finds all three in the description of the same MCP server.

*The team uses a different SmartBear tool.* The listing puts "including" before its seven names, so the list is not worded as exhaustive, but only BugSnag, PactFlow, QMetry, Reflect, Swagger, Zephyr and QTM4J are confirmed by name.

A team that finds its tool among these can follow the "Add to Claude" link on the plugin's page, claude.com/marketplace/plugins/smartbear-mcp.